Selecting multiple emails at once in Claude for Outlook exposes their subjects to Claude. If a user selects five messages and one of them has a Microsoft Purview label that the organization blocks, Claude can see all five subjects, the blocked message's subject among them. Subjects in a multi-email selection are a case not covered by sensitivity label blocking, the Enterprise plan setting that otherwise keeps Claude from reading labeled email for members signed in with a Claude organization account.